Wei is a contract engineer fixing a client's data pipeline this afternoon. He wants his terminal coding charged to that client's Claude project and would rather not edit configuration files.

In a Claude Enterprise organization with project tags, the `/project` command in Claude Code 2.1.345 or later sets the project that usage is attributed to. Wei signs in with his Claude account on his own computer, then runs `/project` with the project's ID or URL. The setting lasts until Claude Code restarts. In the terminal, adding `--save` keeps it for that folder, which helps if he returns tomorrow.

A project that his admin set with the `attributionProject` setting can't be changed this way. His usage only counts toward a project he can open, and `/project` doesn't appear when telemetry is turned off.